Lena leads a small web team and is deciding whether an experimental Windows sandbox option covers enough of their daily work to be worth a trial.

The README of the Anthropic Sandbox Runtime (srt) lists what works under its MXC backend, selected with `windows.backend: 'mxc'`. The network fence works, meaning that only the proxy is reachable. Commands can read everywhere on the system drive except the deny-list. Writes succeed only inside `allowWrite` and in the host's temp folder, addressed by its full path. Both `allowRead` and `allowWrite` can be set per command, and credential masking of environment variables works.

For tools, the README names cmd, PowerShell, git, node and whoami as examples of everyday programs that run. Since Lena's scripts use PowerShell, git and node, she can add the project directory to `allowWrite` and begin the trial.